**Q: Right now I cram our internal user ID into the vault's display name, like "Alice usr_abc123". Is there a cleaner place for it in the Managed Agents Java SDK?**

Yes, put it in metadata. A Claude Managed Agents vault, which stores MCP server credentials, can carry metadata entries that you set on `VaultCreateParams`. Build a `VaultCreateParams.Metadata`, add the key with `putAdditionalProperty`, and wrap the value with `JsonValue.from`. Import `JsonValue` from `com.anthropic.core`.

```java
import com.anthropic.core.JsonValue;
import com.anthropic.models.beta.vaults.VaultCreateParams;

var vault = client.beta().vaults().create(VaultCreateParams.builder()
    .displayName("Alice")
    .metadata(VaultCreateParams.Metadata.builder()
        .putAdditionalProperty("external_user_id", JsonValue.from("usr_abc123"))
        .build())
    .build());
```

The display name now holds only the readable label, and the ID from your own system sits under `external_user_id`. Vault calls belong to the SDK's `client.beta()` namespace.